**Design note: permissions and routing for an internal Claude dashboard**

*Context.* We want one dashboard for our organization on Claude Models on Google Cloud (Anthropic managed), the Claude API that Anthropic runs and we reach through our Google Cloud project. This note settles data sources, URL, and IAM role.

*Data sources.*

| Panel | Source on this offering |
|---|---|
| Usage | Usage and Cost Analytics API (beta), or the usage endpoint of the legacy Usage and Cost API |
| Cost | Usage and Cost Analytics API (beta); the legacy API offers only its usage endpoint here |
| Rate limits | Rate Limits API, for reading limits |
| Workspaces | Workspace endpoints of the Admin API |
| Activity | Activity Feed, through the API |
| Safety cases | Safety Cases API (beta) |

*Routing.* Every row uses the base URL without the workspace. That covers the workspace, usage, cost, and rate limit endpoints, the Activity Feed, and the Safety Cases API. The dashboard therefore keeps a base URL setting separate from any workspace-specific one.

*Role.* There are three predefined IAM roles, and `roles/claude.admin` is the only one that allows usage, cost, and Safety Cases API calls. An identity holding either of the other two predefined roles couldn't fill those three panels. The dashboard's backend gets `roles/claude.admin`.

*Out of scope.* Organization and workspace spend limits are available in the Claude Console, so the dashboard links there. Attribution to end customers relies on user profiles, which this offering supports, and is left for a later version.